Months after an experiment, a data steward wants to trace which program recorded a result, which file it came from and which tool converted it. He needs a fixed place for that history in every converted record.

The Field Classification Guide, a reference in the instrument-data-to-allotrope skill of Anthropic's bio-research plugin, assigns that role to the `data-system-document` of the Allotrope Simple Model (ASM). It covers software used for acquisition, analysis or conversion, and its rule says that a value describing software, file metadata or data provenance goes there.

The program's name becomes `software-name` (such as "Chromeleon" or "Gen5") and its version `software-version` (such as "7.3.2"). The file's name is `file-name` ("experiment_001.xlsx"), while its path is `file-identifier` ("/data/runs/2024-01-15/"). The guide also lists `ASM-converter-name`, under the field type Database ID, with the example value "allotropy v0.1.55".